The 6-hour autonomy limit applies to Managed Agents sessions on Claude Platform on AWS, the Anthropic-operated service with AWS IAM access control. A session is running autonomously when it receives no user events, and it can do so for at most 6 hours before it needs reauthentication. Sending any user-role event lets it continue. The limit is one of three ways Managed Agents there differs from the first-party platform.